**Once I add a Skill in Claude, do its instructions stay active in every chat, the way my project files do?**

Persistence works differently for the two features. Knowledge stored in a Claude project is available across all chats in that project, so uploaded reference files inform each conversation there. A Skill, which is a folder of instructions, scripts and resources defining a process, has its instructions applied when the Skill is invoked. You typically don't trigger that yourself, since Claude selects Skills automatically based on your request. A blog drafting Skill, for example, comes into play when you work on a relevant task, whereas customer profiles in a project remain available in all of that project's chats.